At the end of a debugging session in Anthropic's Engineering plugin, the findings are written up in markdown under four headings. Reproduction records the expected behavior, the actual behavior, and the steps. Root Cause explains why the bug occurs. Fix gives the code changes or configuration fixes needed. Prevention lists a test to add and a guard to put in place. The `/debug` skill in the knowledge-work-plugins repository calls this template a Debug Report and titles it as follows:

```markdown
## Debug Report: [Issue Summary]
```